**Memo to developers: preparing work for our Agent Platform environment**

Our Claude Code self-hosted environment now sends model requests to Google Cloud's Agent Platform, formerly Vertex AI. A self-hosted environment runs cloud sessions on our own hosts through a runner process, and the feature is in public beta on Team and Enterprise plans. Three things affect how you prepare a task.

**Commit your inputs.** On Agent Platform, as on Amazon Bedrock, attachments don't arrive. A log or spreadsheet that you attach in claude.ai, the desktop app or the mobile app won't reach the session. Add it to the repository, or ask the platform team to place it on the runner. The return path is closed as well, since Claude can't use the `SendUserFile` tool to send you files from these sessions.

**Don't count on your account's skills or plugins.** Sessions on either of those providers don't download what you have enabled for your claude.ai account.

**Plan MCP tools for programmatic sessions.** This point depends on how a session is created. When an organization has connector delivery enabled, Anthropic's control plane delivers claude.ai connectors to interactively created self-hosted sessions, using server-provided MCP configuration routed through `api.anthropic.com`. A CLI dispatch, or any other session created programmatically, receives none. The session can't fetch them on its own either, because the OAuth token of the Claude Code process carries no scope for doing so. If a dispatched job needs an MCP server, provide it from another source, such as a `.mcp.json` committed to the repository or a server the platform team adds to the runner image with `claude mcp add --scope user`.